**Zero data retention (ZDR) for Claude Code and the Claude GitHub App**

Zero data retention (ZDR) is a configuration that an organization can have enabled for Claude Code. One of its effects concerns GitHub: while ZDR is enabled for Claude Code, the organization can't link the Claude GitHub App to its Claude organization. An organization in this position that needs the link should raise its ZDR configuration with its Anthropic account team.